**A recorded talk on building with Claude Managed Agents and the Claude Agent SDK**

For lessons from a company that built products on both Claude Managed Agents and the Claude Agent SDK, there is a recorded talk by AirOps from Code w/ Claude 2026. The lessons, described as opinionated, came from developing AirOps Next for content marketing work. The session is listed on claude.com under the title "How AirOps chases friction to build AI products with Claude."